**`citations` on text blocks in the Claude Messages API (beta)**

`citations` is a field of each `text` block in a `POST /v1/messages` response. It is either null or an array of citations supporting that block. The citation type follows the type of document being cited: `page_location` for a PDF, `char_location` for plain text, and `content_block_location` for a content document. Two more citation objects exist, `BetaCitationsWebSearchResultLocation` for web search results and `BetaCitationSearchResultLocation` for search results.